A developer writing an issue-tracker bot wants the step that asks Claude for a weekly summary to show up in her traces as one named operation, with the Claude work beneath it. Her first draft starts a span and ends it on the line after the call, which skips the ending whenever the call throws.

The Java pattern for wrapping an Anthropic SDK call in an application's own OpenTelemetry span (a timed record of an operation) has three parts:

```java
Span span = tracer.spanBuilder("summarize_issues").startSpan();
try (Scope scope = span.makeCurrent()) {
    // Anthropic Java SDK call
} finally {
    span.end();
}
```

`startSpan()` begins the span named `summarize_issues` on her `tracer`. `makeCurrent()` in the try-with-resources header makes it the active span for the block. `span.end()` sits in `finally`, so it runs on failure too. Her span then contains the SDK span, which contains the API span.